Some things cannot be detected by tfcompat, the check that tests pull requests to the Anthropic Terraform provider for breaking changes. A contributor to anthropics/terraform-provider-anthropic who wants to know those limits, or who wants an explanation of the way the check operates, finds both in the tool's own directory, in the file `tools/tfcompat/README.md`.